`claude_gdrive_integration_created` is an activity type in the Claude Compliance API's activity feed, which `GET /v1/compliance/activities` returns. It records that a Google Drive integration was enabled for the organization. Its required `integration_id` string is the tagged ID of that integration, for example "claude_sync_source_01HX...". The optional `folder_id` identifies the Google Drive folder that the integration is connected to, when that folder is known, and it can be null. The activity can also carry an optional `attestations` array of objects.

```
GET /v1/compliance/activities?activity_types[]=claude_gdrive_integration_created
```